Two services at a publishing house, a blurb writer and an index builder, are both locked out of the Claude API with `401` errors, and the Claude Console gives each a different reason.

Both use Workload Identity Federation with tokens (JWT-SVIDs) from Idira Secure Workload Access (SWA), and both reasons on the **Authentication events** tab lead to the issuer URL.

The blurb writer shows `jwt_issuer_mismatch`. The developer reads the token's `iss` claim. If it is the SWA trust domain's issuer URL, the federation issuer's `issuer_url` must be set to exactly that value, including any trailing slash.

The index builder shows `jwt_kid_not_in_jwks`. Here the check is which issuer the federation rule uses: it should have the SWA issuer URL, not the Kubernetes cluster's. If the URL is already right, the next thing to examine is key rotation and caching.